A lead level designer wants to hand Claude a sweeping change across many actors in a map, but she is nervous. She worries about losing work partway through, about the editor freezing, and about commands landing while something is still compiling.

The Unreal Engine Skills plugin, which lets Claude Code control Unreal Editor over the Model Context Protocol, has built-in safety rules that match those three worries. First, bulk changes are subject to save-before-and-after: work is saved ahead of the change and again once it is done. Second, execution is serial, one operation after another, and the stated reason is to avoid game-thread deadlocks. Third, the rules enforce compilation wait guards.

The rules are part of the plugin itself. For her map-wide edit, they call for a save at each end and for the tool calls in between to run in sequence.